Getting a fully cited report from Westlaw Deep Research is possible through a plugin listed in Anthropic's Claude for Legal repository. The workflow begins the research, polls it, and then presents the report. All of this happens through `/cocounsel-legal:deep-research`, which runs the deep-research skill and is the only command listed for the cocounsel-legal (Thomson Reuters) plugin.